A startup engineer watching her API bill needs to decide how many old screenshots her agent should keep resending. In the computer-use-best-practices demo in anthropics/claude-quickstarts, the setting `image_prune_strategy` offers three answers.

With `"none"`, every screenshot stays in the history. With `"simple"`, only the last N are kept, an approach the demo labels cache-hostile. The default, `"interval"`, keeps the request prefix stable for `image_prune_interval` turns.

The distinction matters because prompt caching helps only when the prefix of the request is byte-identical between calls. Keeping the last N images changes which image is replaced on every turn once N is exceeded, so the cache misses each turn. The interval strategy avoids that, and she can leave the default in place. To disable pruning for a test, she writes this in her TOML config:

```toml
image_prune_strategy = "none"
```